A chart or diagram that Claude draws inside a reply doesn't become a separate saved item on its own. It belongs to the response in which it appeared, and no separate copy is stored as the conversation continues unless the user chooses to keep one. A whiteboard sketch is the right comparison, rather than a finished file. This default impermanence describes custom visuals, the beta feature in Claude chat and Cowork on web and desktop.